**Decision guide: where a number came from in quote-build**

The quote-build skill of the Claude for Manufacturing plugin ranks each operation's hours from rung 1 (a current routing) down to rung 4 (first principles). These questions decide how a value of uncertain origin is treated.

**Where did the cutting data come from?** Each op records a `cutting_data_basis`:

- From the Plant context table or the named Fusion tool library: `plant_library`.
- Typed by the estimator during this run and recorded: `estimator_entered`.
- Fusion's own library feeds: `fusion_default`. The op is demoted to rung 4 and labelled "library defaults, not plant data".

On the CAM path in Fusion, the tool is set first, the feeds last, and the values are read back.

**Is the material missing from the cutting data?** The formula-based feature path then cannot compute a cut time. Run time for that op drops to rung 4, unless the estimator supplies data and makes it `estimator_entered`.

**Is a tool class missing, such as a reamer or a chamfer mill?** Borrow the nearest row the table has, say which row it is and that it stands in, and mark that element rung 4. A handbook SFM or "typical" feed is forbidden, because the skill treats it as a rate the model invented.

**Is there no measured spread for a range?** Do not wrap the figure in a percentage band. The skill regards "±15%" with no source as an invented number carrying a plus-minus sign.

**Is a plant value only assumed?** If it accounts for more of a gap between rungs than the variance threshold, name it as a driver with its `Basis: assumed` tag. In the skill's illustration, a 0.5 min tool change over fourteen changes costs seven minutes a piece, and against a measured 0.15 min it explains most of a 36% gap.